**Q: If I kick off work in a Claude Code project and shut my laptop to catch a train, does everything stop?**

Cloud threads keep going after you close the laptop. In Claude Code Projects (public beta on Pro, Max, Ultra, Team, and Enterprise plans), Claude starts a thread for each task you give it, and the threads run in parallel. Each one is a cloud session unless you let Claude run it on your computer, and the ability to continue with the laptop closed is a property of the cloud threads.

You don't lose control on the train either, because you can check on threads and steer them from your phone.